**Decision guide: when a Canva candidate goes wrong in canva-creator**

The canva-creator skill in Anthropic's small-business plugin creates several candidate designs for each social post and handles failures one candidate at a time. Its instructions to Claude depend on the symptom.

**The job returns `JOB_FAILED`.** Success requires `status == "success"` and a `result.design.id` from `GET /autofills/{job_id}`. On failure, read `job.error.message`, correct the field values or asset IDs, and retry once.

**`RATE_LIMIT_EXCEEDED` appears for the first time this session.** Treat it as a transient spike. Wait 60 seconds and retry that one candidate once.

**`RATE_LIMIT_EXCEEDED` appears again, or Canva returns `quota_exceeded` or a daily-cap error.** Stop generating at once and do not retry. Report progress and let the owner choose among 1 candidate per remaining row, a pause that resumes in 60 minutes when quota refills, or ending generation and moving to captions.

**The export looks wrong.** Four signs point to an unfilled slot or a wrong asset: a generic landscape with clouds and green hills, solid gray rectangles where a photo belongs, lorem-ipsum or template-default text, and a subject that does not match the brief. Fix the `asset.id` (the ID Canva gives an uploaded photo) and regenerate only that candidate.

**The second attempt also fails.** Ask the owner whether to skip the candidate, use a simpler template for it alone, or try a different photo.

**The preview does not display.** Candidates normally appear in the native Cowork carousel. If it does not render or one position is broken, embed the permanent export PNG URLs. As a last resort, link to `https://www.canva.com/d/{design_id}`. Re-embedding `design.canva.ai` URLs is never allowed.